**Why the upload can wait until the pipeline is set up**

An upload to a plugin that is not yet pinned can cost members the plugin, and this matters when a content scan blocks the version you wanted. With Claude Platform's Plugins API, look first for a stored version that already holds the right content. Failing that, an unpinned plugin whose served version is not withheld by its scan can finish setup on that version, and the new files go up afterward through the steps for each new build. Uploading right away is for the remaining cases. This ordering belongs to the setup stage of a release pipeline.